A freelance marketer handles several clients, each with its own look, and she wants to know what the Moda plugin gives Claude for dealing with brands. Moda is a design plugin in the Claude marketplace, and adding a brand is the setup step that follows connecting it. Tools are the named actions a plugin makes available to Claude, and Moda's list includes four whose names begin with `brand_`:

```
brand_create
brand_list
brand_show
brand_update
```

The names end in create, list, show, and update. Brands matter here because Moda's listing describes the plugin's output as on-brand work, and one of its suggested prompts is "Make three Meta ad concepts in our brand."